# Six output formats in the Small Business plugin, compared

The brand-style skill in Anthropic's Small Business plugin lets an owner choose how the plugin delivers its work. Claude presents six options as a multiple choice and stores the answer verbatim as one of six fixed values.

| Option | What the owner receives | Stored value | Connector needed |
|---|---|---|---|
| Visual artifacts (default) | Styled pages viewed in place | `visual artifacts` | None listed |
| Word docs | DOCX files to download | `docx` | None listed |
| Markdown | Plain .md files to download | `md` | None listed |
| Notion | Pages in the owner's Notion workspace | `notion` | Notion |
| Canva | Canva Docs in the owner's Canva account | `canva` | Canva |
| Best for the skill | Whatever each skill picks as fitting its job | `best for skill` | None listed |

The question is skipped when the owner came only to change colors and a preference is already stored.

Notion and Canva differ from the other options because each depends on a connector, which links Claude to that service, and each carries a follow-up question. For Notion, Claude asks where in the workspace the pages should land. For Canva, the follow-up depends on the connection. With the connector in place, Claude runs `list-brand-kits` and asks once which brand kit to apply, or none. Without it, the first skill that delivers to Canva asks.

A missing connector does not block the choice. The skill tells Claude to store the Notion or Canva preference anyway, to explain that deliverables fall back to visual artifacts until the connector is connected, and to offer help connecting it.